**I sit in a lot of meetings and half the follow-up happens over email. A colleague told me Fyxer for Claude only looks at the inbox, so it wouldn't help with the meeting side. Is that true?**

No, your colleague is mistaken. According to its Claude marketplace listing, the Fyxer plugin lets you ask questions across both your inbox and your meeting notes. The listing names three things those questions can surface: action items, decisions and key discussions. It also says you can pull up meeting summaries and transcripts. You could, for example, ask what was decided about a project and what action items came out of it, and then bring up the transcript of the meeting where it was discussed.